# How a browser call is addressed: toolset, member and target

An application that offers Claude several tools has to work out, for each `tool_use` block, who handles it and what it points at. The browser use tool (`browser_toolset_20260801`) settles this at three levels.

**Toolset.** The browser entry can share a `tools` array with custom tools, other Anthropic-provided tools and whichever computer use tool versions the model accepts. Names may collide: a custom tool or computer toolset member called `screenshot` is legal, since `toolset_name` separates the calls. Two limits apply. Only one browser toolset entry fits in a request, and `browser` is unavailable as a name for any other entry.

**Member.** `name` selects the member, and `configs` on the toolset entry shapes which members Claude is offered. An entry can add `"read_console": {"enabled": true}` while setting `left_mouse_down`, `left_mouse_up` and `hold_key` to `{"enabled": false}`. Disabled members vanish from the definition Claude receives, but with any supported model, `claude-opus-5-6` included, a call naming one remains possible, and the application replies with an error result.

**Target.** Browser coordinates are viewport pixels. Computer use works independently and measures in desktop screenshot pixels. Some calls use no coordinates at all, as this call to the optional `file_upload` member shows:

```json
{
  "type": "tool_use",
  "id": "toolu_01N7gVzFEfZjLjgsYwnrPgrF",
  "name": "file_upload",
  "toolset_name": "browser",
  "input": {
    "target": { "type": "ref", "ref": "ref_12" },
    "paths": ["/home/user/uploads/summary.pdf"],
    "tab_id": "tab-2"
  }
}
```

Here `target` is an element reference, the kind of tag `read_page` attaches to elements. `file_upload` accepts only references because it needs the element's identity. The member is off by default and should be enabled only when resolved paths are confined to a dedicated, allowlisted upload directory.